At a pharmaceutical company on Claude Enterprise, staff may only use desktop add-ons that an administrator has approved. The medicinal chemistry team asks for ToolUniverse, the desktop extension that connects Claude to 600+ scientific tools, and the request lands with the Organization Owner, Leila.

Her organization uses the Desktop Extension Allowlist, the Team and Enterprise setting that restricts which desktop extensions users can access. To add ToolUniverse, she does this:

1. Go to Admin settings > Connectors.
2. Click the "Desktop" tab at the top.
3. Confirm that "Allowlist" is toggled on.
4. Click "Browse" and type "ToolUniverse" in the search field.
5. Click ToolUniverse, then "Add to your team".

Leila then tells the chemists to download the Claude Desktop App and install the extension themselves through Settings > Extensions > "Browse extensions" > "ToolUniverse" > "Install".